An attack success rate of 35.7% fell to 0% on a "challenge" set of four browser-specific attack types after Anthropic applied new mitigations. The browser attacks Anthropic focused on included malicious form fields concealed in a page's Document Object Model (DOM), invisible to people, as well as instructions injected through a URL's text or a tab's title, where perhaps only an agent would notice them. Anthropic published the result in August 2025 for the pilot version of Claude in Chrome.